Building a complete list of the files Claude wrote during code execution means looking in both kinds of result block, because output can arrive as a `BashCodeExecutionToolResultBlock` or as a `CodeExecutionToolResultBlock`. The Anthropic Go SDK lays out generated files identically in the two: range over `b.Content.Content`, and each `output` yields one id in `output.FileID`.

```go
var fileIDs []string
for _, block := range response.Content {
    switch b := block.AsAny().(type) {
    case anthropic.CodeExecutionToolResultBlock:
        for _, output := range b.Content.Content {
            fileIDs = append(fileIDs, output.FileID)
        }
    case anthropic.BashCodeExecutionToolResultBlock:
        if b.Content.Type == "bash_code_execution_result" {
            for _, output := range b.Content.Content {
                fileIDs = append(fileIDs, output.FileID)
            }
        }
    }
}
```